**Checking that a host is ready for a Claude Code self-hosted runner**

*Q: Quick way to tell if this machine's Claude Code can act as a runner?*

Run this on the host:

```bash
claude self-hosted-runner --help
```

A ready host prints the usage text for the runner, the process that executes sessions in a Claude Code self-hosted environment (public beta, Team and Enterprise plans). You'll see flags such as `--environment-secret-file` listed.

If you get the general `claude --help` output instead, the installed version is older than 2.1.224. Update Claude Code, or, if you run `claude` from a container image, rebuild that image with version 2.1.224 or later.